**How do I detect that a session is retrying on self-hosted Claude Managed Agents? (Go client)**

*My dashboard shows `running` the whole time, even when I'm fairly sure something failed and is being retried.*

Status won't reveal it. On a self-hosted server, sessions stay `running` during retries, and the `rescheduling` status never appears, so a filter on that status returns nothing.

Use events instead. Watch for `session.error` events whose retry status has the type `retrying`. The field's name depends on the SDK language:

| Language | Field |
| --- | --- |
| Go, C# | `RetryStatus` |
| Java, PHP | `retryStatus` |
| Other languages | `retry_status` |

In your Go client, check `RetryStatus` on each `session.error` event and mark the session as retrying from that.